**Annotated timeline: the last answer, then `retries_exhausted`**

A report-building agent runs in a Claude Managed Agents session with async tools (beta, header `managed-agents-2026-04-01`). Its scripts make the tool calls, and one script has called a custom tool that the application's code answers.

1. The thread is idle with `requires_action`. Exactly one call waits on the application.
2. The application sends its answer, and the server starts to run the thread again.
3. A `session.error` event arrives. Its `retry_status` has the type `exhausted`, and the error comes from outside a model request.
4. The thread goes idle with `retries_exhausted`.
5. The application sends a message, and the thread runs.

**Note on step 4.** After an ordinary stop, an idle event with the stop's own reason means that no script is open. Here that reading is wrong, because the scripts are still open. The same is true when this error comes after the server resumes its work on a `running` thread.

**Note on step 5.** The open scripts don't continue. The server ends all of them when the thread next runs, even any that wait on the developer. Ending a script closes its open calls, and an answer for a closed call has no effect on that call.

**What would change the timeline.** An error of this kind has two possible idle outcomes when it comes as a thread starts to run again. Had another call still been waiting on the application after step 2, step 4 would show `requires_action` again. `retries_exhausted` appears when the last waiting call was answered or the server was resuming a `running` thread.